**Optional headers on Remove Federation Rule Workspace**

The Claude API's Remove Federation Rule Workspace endpoint (beta), used to disable a workload identity federation rule for a workspace, accepts two optional request headers. `anthropic-version` is a string, for example `2026-10-21`. `anthropic-beta` is an array of AnthropicBeta values. These headers are separate from authentication, which is done with an OAuth access token that has the `org:admin` scope and not with an Admin API key.